A travel-planning site wants Claude to turn raw destination facts into guide cards, but the developer isn't sure how to arrange the prompt. A four-part layout for constraining Claude with an example works here. First, state Claude's role and task. Second, wrap the input in XML tags. Third, write "Output following this example format:" and show a sample structure. Last, ask Claude to apply that format to the real items.

```text
As a Travel Guide AI, your task is to describe destinations. Here is our data:
<data>
{{DATA}}
</data>

Output following this example format:

<destination>
  <name>Sample City</name>
  <overview>A 50-word summary.</overview>
  <highlights>- Bullet points</highlights>
</destination>

Now, describe Lisbon and Porto using this format.
```

`{{DATA}}` marks where the site inserts its destination facts. An example like this steers Claude more effectively than abstract instructions about layout.